**Q: I've run one dream in the "Agents that remember" workshop. I take it the idea is to rerun it with variations rather than accept the first result?**

A: That's right, the workshop's check-in invites exactly that. Dreaming, in Claude Managed Agents, reads a memory store and session transcripts and writes a new store. After inspecting the output, the workshop asks how Claude reorganized the files compared with the live store; its CLI example runs the dream on `claude-opus-4-7`. It proposes two experiments. One is to rerun with different `--instructions`, the optional steering prompt for `ant beta:dreams create`. The other is to create more sessions with the memory store attached and dream over them, watching how Dreaming modifies the memory and how that changes when the instructions change.